Priya led a small mobile team and liked to tell her colleagues what had changed in their tools. For Claude Code, her habit was to leave the terminal, open a browser and hunt for the list of changes whenever someone asked whether a behavior was new.

Claude Code 0.2.37, released on April 2, 2025, gave her a shorter route. It added a slash command, meaning a command typed into the Claude Code prompt with a leading slash, that let users view release notes at any time:

```
/release-notes
```

Because the command was available whenever she wanted it, Priya could type it in the middle of a session when a question came up. Pairing it with `claude --version`, which reports the installed version, let her match the notes against what was on her machine.